What do a burst of traffic, a month of heavy spending and a large variety of JSON output schemas have in common on the Claude API? Each can exhaust an allowance: a per-minute request or token limit, the usage tier's monthly spend cap, or (on Claude Opus 5.6 and Claude Sonnet 5.6) the organization's share of schema compilation time. All three surface as status 429 with type `rate_limit_error`. The schema case is platform dependent and shows up as 529 on Amazon Bedrock and Vertex AI.